**`SKILL.md` frontmatter in an uploaded plugin**

Every `SKILL.md` under `skills/`, or in a path that the manifest lists under `skills`, needs valid YAML frontmatter with `name` and `description` when uploaded through the Claude Enterprise Plugins API. Neither value may contain XML tags such as `<example>`. Names must be unique among skills, among commands, and among agents. A command or agent in a subfolder of `commands/` or `agents/` has that subfolder in its name, except for a file or subfolder that the manifest names directly.

```yaml
---
name: changelog
description: Summarizes merged changes.
---
```